**How do I stop re-explaining a deal in every new chat?**

I'm juggling three deals and each conversation with Claude starts from zero. What's a sane way to organize this?

**Answer:** Consider Claude's projects feature. A project lets you build a knowledge base that Claude can reference across multiple conversations, so context carries through a complex financial analysis. Give each deal or investment thesis a separate project, which for you means three. Upload the relevant source materials to each one, such as 10-Ks, investor presentations and financial models. Keep different phases of the analysis organized in dedicated project spaces, and stick to clear naming conventions so that things are easy to find later.